**Briefing: the Vercel connector in the Claude marketplace**

Vercel MCP is Vercel's official MCP server. The Claude marketplace lists it under the name Vercel, as a connector that a user can add to Claude, at https://claude.com/marketplace/plugins/vercel-connector. The listing's one-line summary reads "Analyze, debug, and manage projects and deployments," and the page carries an "Add to Claude" link.

**What the listing claims**

According to the listing, Vercel MCP brings three kinds of work together "all in one place":

1. Searching and navigating documentation.
2. Managing projects and deployments.
3. Analyzing deployment logs.

**What it provides**

The connector comes with seven tools, which are the named operations that the server offers. In the order that the listing gives them, they are:

- `search_vercel_documentation`
- `list_projects`
- `get_project`
- `list_deployments`
- `get_deployment`
- `get_deployment_events`
- `list_teams`

Every name begins with one of three verbs. One tool starts with `search`, three start with `list` (for projects, deployments and teams), and three start with `get` (for a project, a deployment and deployment events). Counted by subject instead, deployments appear in three tool names, projects in two, and documentation and teams in one each.

**Names to keep straight**

Two names refer to the same offering. "Vercel" is the title of the marketplace entry, and "Vercel MCP" is the name that the entry's description gives to the server.